**Page two fails with a 400 whenever someone touches a dropdown in my admin UI**

*It lists Claude Enterprise spend data. The message is "cursor does not match current query parameters".*

Your UI is sending an old cursor with new filters. Spend Limits API cursors, the `next_page` values you pass back as `page`, are bound to the filters that issued them. Changing `user_ids[]`, `period[]`, `status[]` or `actor_ids[]` while passing an earlier cursor produces exactly that 400.

Discard the stored cursor whenever a dropdown changes, and start a new sequence from the first page with the new filters. Within one sequence, keep the query parameters fixed until `next_page` comes back `null`.